Every Claude Tag Bundle, a set of access for Claude in a Slack channel or workspace, needs a name when it is created through the Claude Tag API. The name must fit on one line, must not be blank, and may take at most 200 bytes of UTF-8. It does not have to be unique among Bundles. The beta Create Bundle request takes this name in `display_name`, its one required body parameter, while `description` and `instructions` are optional.